To let Claude query a library consortium's catalog service, a developer builds the token header by joining strings from an environment file. The token has a trailing space, and she is unsure whether to add the word `Bearer` herself.

A `bearer` credential in a Claude Tag Bundle fits this service. It adds HTTP headers to Claude's request and replaces any header of the same name. In the Claude Tag API (beta, Claude Enterprise organizations only), its `headers` field lists objects with a required `name` and a required, secret `value`.

The `value` is everything the header should contain, so the scheme belongs in it. It can't begin or end with a space, so she trims the token first:

```json
{
  "type": "bearer",
  "headers": [
    {"name": "Authorization", "value": "Bearer YOUR_TOKEN"}
  ]
}
```

That object is the credential's `auth` field.